**`client.beta().messages().toolRunner(...)` in Java**

`toolRunner` accepts a built `MessageCreateParams` and returns a `BetaToolRunner`, the Anthropic Java SDK's beta helper for running Claude's tool calls. Model, token limit, user message and tools all go on the builder. After the loop keeps the last message, `block.text().ifPresent(...)` prints only the text blocks. `getWeather` and `calculateSum` are `BetaRunnableTool` objects created beforehand.

```java
BetaToolRunner runner = client.beta().messages()
    .toolRunner(MessageCreateParams.builder()
        .model(Model.CLAUDE_OPUS_5_6)
        .maxTokens(1024)
        .addUserMessage("How warm is Oslo, and what's 8 + 34?")
        .addTool(getWeather)
        .addTool(calculateSum)
        .build());

BetaMessage finalMessage = null;
for (BetaMessage message : runner) {
    finalMessage = message;
}
for (BetaContentBlock block : finalMessage.content()) {
    block.text().ifPresent(textBlock -> IO.println(textBlock.text()));
}
```